**I'd assumed a Claude reply in Rust is basically one string. So why is there a `content` field to loop over?**

A reply is made of content blocks, and the Anthropic Rust SDK (beta) keeps them in `message.content`. Calling `message.text()` gives you the reply's text. Anything else, such as thinking, you read by matching on each block:

```rust
let message = client.messages().create(params).await?;
for block in &message.content {
    match block {
        ContentBlock::Text(block) => println!("{}", block.text),
        ContentBlock::Thinking(block) => println!("Thinking: {}", block.thinking),
        _ => {}
    }
}
```

A `ContentBlock::Text` block stores its string in the `text` field, and a `ContentBlock::Thinking` block stores its string in `thinking`. The final `_ => {}` arm skips every block type that the loop doesn't handle.